A 400 that arrives before any output, names a path such as `messages.7.content.0`, and repeats on every resend of the same body may be a preserved-thinking mismatch. Check the text: the Claude Messages API will say that the `signature` in the `thinking` block is invalid and that "The block is bound to a different conversation." It suggests removing the block or setting `thinking.block_binding.prefix_mismatch_behavior` to "drop_block". This rejecting behavior, chosen under the beta header `thinking-binding-controls-2026-08-01`, is called `error` mode.